"Configured for sensitive data" is the entry on Anthropic's Claude for legal teams page (claude.com/solutions/legal) that covers how Claude can be run when legal data is sensitive. Anthropic says Claude can be run in sandboxed containers. It also lists three features as built into the SDK: network controls, credential isolation, and audit logging.